**Limiting new cloud sessions to shared environments**

An organization on a Team or Enterprise plan can require that its members begin new sessions only in cloud environments shared with the organization. It does so by switching personal cloud environments off, through a setting for Owners. Anthropic added that Owner setting to Claude Code on the web with Claude Code 2.1.347.